A team checking which Google Cloud offering of Claude it uses may find that the answer is neither, which is the case when its code sends an API key to `api.anthropic.com`. To route that traffic through a Google Cloud project, the team can move it from its existing Anthropic organization to Claude Models on Google Cloud (Anthropic managed).